A bootcamp student learns shell tricks by watching Claude Code work, and he copies the commands that succeeded into a text file by hand. He would like that file to fill itself.

A Claude Code hook, a shell command run automatically at a lifecycle event, can keep the log. He uses `PostToolUse` with the `matcher` filter set to `Bash`, so only Bash tool calls trigger it:

```json
{
  "hooks": {
    "PostToolUse": [
      {
        "matcher": "Bash",
        "hooks": [
          {
            "type": "command",
            "command": "jq -r '.tool_input.command' >> ~/.claude/command-log.txt"
          }
        ]
      }
    ]
  }
}
```

`PostToolUse` fires after a command succeeds, so `tool_input.command` contains what ran. The hook receives the event data as JSON on stdin, `jq -r '.tool_input.command'` extracts only the command string, and `>>` appends it to `~/.claude/command-log.txt`.